Two causes explain the memory-specific 403 errors that the Claude API returns to code in a `limited` Claude Managed Agents sandbox. The first is an API key owned by another organization, and the second is an attempt to make a change. For memory store, memory and memory version requests, the messages begin as follows, in that order:

```text
This credential's organization is not allowed from this sandbox or network.
```

```text
Requests sent from a sandbox with restricted network access are not allowed to create, change or delete memory stores or memories.
```

Both are resolved by moving the call out of the sandbox. Managed Agents is in beta (`managed-agents-2026-04-01`).